Work that repeats, like "Every weekday at 8 AM, summarize new messages in my team's Slack channels," can be described to Claude once along with its timing. Because this kind of recurring job can run in the cloud, a powered-off computer doesn't stop it, although anything relying on local files or apps requires Claude Desktop to be open. These are scheduled tasks, part of what the new Claude experience (chat and Claude Cowork combined) offers from any conversation.